Lucía, a product analyst at a company that resells Claude inference, is building a report on which customers Anthropic has approved for special capabilities. She sees the same three words used for different offerings and is unsure whether they always mean the same thing.

In the Claude API, a user profile represents one end customer, and a program is a set of capabilities or exemptions that Anthropic approves for that entity. `UserProfileProgramStatus` is a profile's status in a program: `active`, `pending` or `rejected`. Each program's own `status` field says what those values mean there.

Enterprise Frontier Safeguards is an example. In that program `pending` means Anthropic's decision is awaited, `active` means the entity is approved, and `rejected` means Anthropic declined or removed it. There, `active` does not mean any one feature is approved. Lucía should interpret the values program by program.